**Q: "Dead dial" in Claude cost tuning: meaning?**

It describes a model family for which raising the effort level left realized thinking tokens unchanged. Picture the search as a grid with one row per model and effort rising to the right. If you step from one effort level to the next and thinking tokens per case stay the same, the setting is not changing the work the model does. Every cell further right in that row is then the same cell at a higher price. Treat the row as exhausted and stop probing it. Judge this from the token telemetry, because a small score change on a single run can come from sampling alone.